Subagents and workflows that are suddenly on, together with a vanished `agents` list, are the side effects of one particular mistake in Claude Managed Agents (beta). A developer wanted to remove the advisor model from an agent on the older `coordinator` type and sent `{"type": "multiagent_20261001", "advisor": {"type": "disabled"}}`. Because the type differed, the whole `multiagent` block was replaced, leaving `subagents` and `workflows` at their enabled defaults. That block is safe only for agents that already have the `multiagent_20261001` type.